**Generous limits on every workspace: does total capacity grow?**

*Thought experiment from someone who likes loopholes. If I give each of our Claude Platform workspaces a big rate limit, or use the Rate Limits API to write a number higher than our organization's, do we get more throughput overall?*

Neither trick adds capacity. Organization-wide limits always apply, even when the individual workspace limits add up to a larger total. Your workspaces' combined traffic remains bound by the organization's limits.

The API route can look as if it worked, because the Rate Limits API stores a workspace rate limit that is above the organization's. Storing isn't enforcing, though: the lower of the two values is the one enforced. With a workspace value above the organization's, the organization's limit is what your requests run into.